Hannah owns her design agency's GitHub organization. One morning GitHub asks her to approve extra access for the Claude app she installed months ago, though nobody on her team turned on anything new. She worries that the access has already expanded without her.

It has not. The Claude GitHub App's permission set can change ahead of the features that use it, so a request may arrive before any visible feature does. When the app asks for a permission it didn't have before, GitHub prompts the account owner to approve it. For an organization install like Hannah's, the prompt goes to an organization owner. Until that person approves, the installation keeps its old permissions.

As an example, when Actions access changes from read to write, the app can re-run workflows rather than only view runs and logs, so GitHub asks the owner to approve that change.